A customer support desk keeps ticket threads open for weeks and resends the history with every reply. The team moves to Claude Opus 5.6, which rejects the name of their order lookup server, `localhost:8080`. Renaming it in the request settings covers new tickets, but open threads still contain the old name.

With the MCP connector, which links requests to MCP servers, a running conversation needs the rename in three places: `mcp_servers`, `tools`, and the `server_name` of each `mcp_tool_use` block sent back in the history. That last field is `serverName` in the Java and PHP SDKs and `ServerName` in the C# and Go SDKs.

Changing `server_name` in those blocks edits earlier turns of the conversation, so the team might need to drop the failing blocks. New conversations need only the `mcp_servers` and `tools` changes.